**Helping users recognize where a link goes**

A user deciding whether to follow a link from an MCP App in Claude is shown the destination URL and has to judge it. Developers should therefore build enough context into the app's interface for that address to be recognizable. The moment this pays off is when a `ui/open-link` request for a web URL brings up the **Open external link** confirmation modal.